`inference.region` has no default on a self-hosted Claude Managed Agents server and means something different for each of its two providers. For `vertex` it is a location in Google Cloud's Agent Platform and is required. For `bedrock` it is an AWS Region, and omitting it leaves the choice to the AWS SDK's default chain. Its variable is `CMA_INFERENCE__REGION`. A `vertex` setup also needs `inference.project_id` (`CMA_INFERENCE__PROJECT_ID`), the Google Cloud project for the calls, unless the Google credential names a project.